**Credential errors and the AWS credential cache in Claude Code**

A credential error returned by the API empties the in-memory cache where Claude Code keeps AWS credentials for Amazon Bedrock. That cache normally holds the output of the AWS default credential provider chain so it can be reused across requests. After the error clears it, the retry resolves fresh credentials from the chain.